`claude --mcp-debug` is a way of launching Claude Code that helps identify configuration issues with MCP servers. MCP, the Model Context Protocol, is how such servers connect Claude to external tools and services. The command is given as a debugging tip in the MCP reference of the claude-automation-recommender skill, which belongs to the Claude Code Setup plugin in the anthropics/claude-plugins-official repository.

```
claude --mcp-debug
```